**Restoring prompts for a single server**

A publishing house connects Box, Notion, and Slack. Femi, the administrator, is happy with quiet lookups in Notion and Slack, but editors want to confirm which Box manuscript Claude opens, since many versions share a title.

In Claude Desktop on 3P, version 20.3155.0 or later, read-only tools with no policy entry on those vendors' own MCP servers run without a prompt in the Claude tab. Before devices update, Femi edits `toolPolicy` in the Box entry of `managedMcpServers`. He can set a single tool to `"ask"` by name, or cover every tool of the server:

```json
"toolPolicy": { "*": "ask" }
```

Claude then asks in Auto mode too. Scheduled work slows down as a result: users can't approve the tool for later runs of a scheduled task, so each run that calls the tool waits for the user.